**Q: Our chat UI should display "Searching for…" with the actual query, and later the sources. Where does that data show up in a streamed Claude Messages API response?**

With the web search tool, a `content_block_start` event opens a `server_tool_use` block named `web_search`. The query follows in a `content_block_delta` event, as an `input_json_delta` whose `partial_json` holds the text. The stream pauses while the search runs. Next, another `content_block_start` delivers a `web_search_tool_result` block, and its `tool_use_id` equals the `server_tool_use` block's `id`, which lets you pair results with their query. Claude's response with citations comes last.

```sse
event: content_block_start
data: {"type": "content_block_start", "index": 1, "content_block": {"type": "server_tool_use", "id": "srvtoolu_xyz789", "name": "web_search"}}

event: content_block_delta
data: {"type": "content_block_delta", "index": 1, "delta": {"type": "input_json_delta", "partial_json": "{\"query\":\"latest quantum computing breakthroughs 2025\"}"}}

event: content_block_start
data: {"type": "content_block_start", "index": 2, "content_block": {"type": "web_search_tool_result", "tool_use_id": "srvtoolu_xyz789", "content": [{"type": "web_search_result", "title": "Quantum Computing Breakthroughs in 2025", "url": "https://example.com"}]}}
```